# Design note: identity and placement in Claude for Government

Getting a person into Claude for Government involves two questions: who the person is, and which organization they join. An organization is a group of users sharing seats and policies within the tenant, which is the agency's overall deployment. The product handles the two questions with different mechanisms.

## Identity is configured at the tenant

A tenant administrator connects the agency's single sign-on on the **Identity and access** page. Directory provisioning (SCIM) is connected on the same page and is optional.

The single sign-on connection belongs to the tenant, and every organization uses it. An agency that later adds an organization for a new program does not configure identity a second time.

## Placement comes from routing rules

Since the connection is common to all organizations, something else has to decide where each person goes. Routing rules do that job by determining the organization that each person joins. A user is never a member of more than one organization at a time, so each person has a single destination.

## Consequences to plan for

1. **Single sign-on alone does not admit new staff.** A new person who matches no routing rule cannot sign in until someone adds a rule that covers them. Rules should account for every group that is expected to use Claude.
2. **Rule edits reach existing accounts.** Changing a rule can move people who already have an account, so its effect is not confined to newcomers.
3. **Shared staff need one home.** Someone who supports two offices, each with its own organization, can be in only one of them at any given time.